**Paying top rate for spreadsheet formulas that were easy**

Every formula that an accounting add-in generates through the Claude API goes through a validator that recalculates known cases. Most requests are simple, yet all of them run with deep thinking because a few need it.

The validator is a usable failure signal, as tests or a checker would be, and it opens up a cheaper arrangement: re-running failures at higher effort. Effort (`output_config.effort`, on models that expose it) scales thinking and tool-call depth. Send every request at a low setting first, validate the result, and send only the failures again at a higher setting.

In Anthropic's coding runs, this pattern held or slightly beat the pass rate of running everything at the higher setting, for a little over half the cost, with the failed cheap attempts counted. The figure is directional. Adopt the pattern for the saving, and price in the validator and the doubled wall-clock time on failures.